`SendChatMsgTo(msgInfo)` sends a chat message in the Zoom Windows Meeting SDK and returns an `SDKError` code. The partner-built Zoom plugin's Windows chat example handles that code with a switch covering success, invalid parameters, missing permission and unavailable chat (possibly because the app is not in a meeting), plus a default case that prints any other code.

```cpp
SDKError err = g_chatController->SendChatMsgTo(msgInfo);
switch (err) {
    case SDKERR_SUCCESS:
        std::cout << "Message sent" << std::endl;
        break;
    case SDKERR_INVALID_PARAMETER:
        std::cerr << "Invalid message parameters" << std::endl;
        break;
    case SDKERR_NO_PERMISSION:
        std::cerr << "No permission to send chat" << std::endl;
        break;
    case SDKERR_WRONG_USAGE:
        std::cerr << "Chat not available (not in meeting?)" << std::endl;
        break;
    default:
        std::cerr << "Failed to send: " << err << std::endl;
}
```